Say an agent in Claude Managed Agents has launched a script, short code that calls a slow tool, and is now waiting. Output from a script would end the wait. So would a script finishing, and so would a new message from your app. Whichever happens, the agent may answer, may begin additional scripts, or may wait again. Sessions behave this way when async tools, in beta on select models, are enabled.